Environment variables that your login shell doesn't export at the time Claude Desktop starts can be absent when Desktop makes an SSH connection on macOS or Linux. The remedy has two parts. First add the export to a startup file for your shell, such as `~/.zshrc`, and then quit and reopen Desktop. This addresses the case of a `ProxyCommand` that works in your terminal but not in Desktop.